After switching a support bot's calls over to the beta side of the Anthropic TypeScript SDK, Tomasz finds that the type names in his helper functions no longer match what the calls are declared to return. He also wonders whether his request logging needs new URL patterns.

The URLs stay as they were. The beta Messages methods use the same paths as the non-beta `client.messages` methods, and the return types gain a `Beta` prefix:

```ts
client.beta.messages.create({ ...params });
// POST /v1/messages -> BetaMessage

client.beta.messages.countTokens({ ...params });
// POST /v1/messages/count_tokens -> BetaMessageTokensCount
```

Where his helpers named `Message`, the type returned by `client.messages.create`, they should now name `BetaMessage`. Where they named `MessageTokensCount`, returned by `client.messages.countTokens`, they should name `BetaMessageTokensCount`. His log filters for `/v1/messages` and `/v1/messages/count_tokens` still apply.